The worker in a `self_hosted` Claude Managed Agents (beta) environment is an outbound-polling worker, and it is how tool execution reaches a container you control. `bash` commands, file operations and code all execute in that container. You control its egress, meaning its outbound network traffic. For that reason the environment's `networking` block, which sets the network policy for cloud containers, does not apply.